Before running any shell script from a repository, Kwame, a systems administrator, wants to know what it needs and what it will create. In the Sentry triage quickstart for Claude Managed Agents (`anthropics/claude-quickstarts`), provisioning is `./agents/setup.sh`. It needs the `ant` CLI 2.0 or later, `jq` and `uv`. The script first records the Sentry organization and project slugs in `sentry-config.json`, an ignored file. It then runs:

```
ant apply --yes agents environments vaults
```

That command creates the agent, the environment and the vault, and records their IDs in `claude-lock.json`. Finally, the script runs `oauth_setup.py`, which saves an OAuth grant to the vault for unattended runs, but only when the vault has no credential for `https://mcp.sentry.dev/mcp`, Sentry's hosted MCP server.